# Troubleshooting: an allow rule doesn't approve an `rm` with `$(...)` in Claude Code

**Symptom.** An allow rule covers your `rm` commands, or a `PreToolUse` hook returns `"allow"` for them, yet a removal that contains a command substitution isn't approved by either.

**Cause.** Claude Code has classified the command as a critical-path removal, an `rm` or `rmdir` aimed at a directory that it protects. Allow rules and `PreToolUse` hooks have no power to approve these, including in modes that skip other prompts. The outcome comes from the session's permission mode instead.

**Find the matching pattern.**

1. `rm -rf "$(pwd)"`: the `rm` is recursive and its whole target is substitution output. Claude Code has no path to inspect until the command runs.
2. `rm -rf ~/$(cmd)`: the substitution trails a critical path. Claude Code evaluates what would be left if `cmd` printed nothing, which here is your home directory.
3. `D=$(pwd); rm -rf "$D"`: the command fills a variable from a directory-printing substitution such as `$(pwd)` or `$(git rev-parse --show-toplevel)`. The value could be your working directory or the root of your repository.

**Fix.** For the third pattern, replace the variable with a literal path. For the first, you can switch off that one check by setting a variable in the environment that launches Claude Code:

```bash
CLAUDE_CODE_DISABLE_SUBSTITUTION_RM_PROMPT=1 claude
```

The check that this variable turns off is the one on a target made only of command substitution output.